# Worked Example: Moving `ant apply` from a Laptop to GitHub Actions

A team keeps its Claude API agents as files under `agents/` and wants merges to `main` applied automatically with the `ant` CLI (version 1.30.0 or later).

**Bootstrap.** One developer runs `ant apply` locally from the repository root and commits the lockfile it writes, `claude-lock.json`. This precedes enabling the workflow, whose last step only commits changes to a lockfile already tracked by Git.

**Identity.** The team uses Workload Identity Federation, where the job presents a GitHub OIDC token. The federation rule is enabled only for the workspace in the lockfile, so no workspace ID is needed in the token exchange. The job runs in the environment `agents-prod`, protected with required reviewers and restricted to `main`, so the rule's `subject_prefix` has to match the token's `sub` claim, `repo:<owner>/<repo>:environment:agents-prod`.

**Job settings.** They grant `id-token: write` for requesting the token and `contents: write` for pushing the lockfile. They set `ANTHROPIC_FEDERATION_RULE_ID` (`fdrl_...`), `ANTHROPIC_SERVICE_ACCOUNT_ID` (`svac_...`), `ANTHROPIC_ORGANIZATION_ID` and `ANTHROPIC_IDENTITY_TOKEN_FILE`, and fill the token file ahead of the apply:

```bash
curl -fsS -H "Authorization: Bearer $ACTIONS_ID_TOKEN_REQUEST_TOKEN" \
  "$ACTIONS_ID_TOKEN_REQUEST_URL&audience=https://api.anthropic.com" \
  | jq -r .value > "$ANTHROPIC_IDENTITY_TOKEN_FILE"
```

**First run.** The draft step was `ant apply .`, which printed the plan and halted with `cannot ask for confirmation without a terminal; re-run with --yes to apply, or --dry-run to see the plan only`. The runner has no terminal, so `--yes` is required to apply. The step becomes `ant apply --yes .`.